**Why is my token function called so often?**

*Logs show my `token_provider` running for every call to Claude Models on Google Cloud (Anthropic managed) from Python. My Go colleague doesn't see this.*

Both observations are expected. A token provider is a function or token source that returns an access token, and the SDK client asks it for one on every request. Caching and refreshing are your responsibility, so build them into the function. Go is the exception: its client takes an `oauth2.TokenSource` and caches the token until it expires.

You pass the provider when creating the client, under these names:

- Python: `token_provider`
- TypeScript: `bearerTokenProvider`
- C#: `GoogleCloudClientOptions.TokenProvider`
- Go: `TokenSource`
- Java: `.bearerTokenSupplier()`
- PHP: `tokenProvider`
- Rust: `Auth::token_provider()`